**Q: Does every developer have to enable APIs and models in our Google Cloud project before using Claude, or is that a one-time thing?**

It's a one-time job per project, and an admin usually handles it. On the Google managed Claude service, a project needs two things in place before anybody can call Claude from it: the Agent Platform API must be turned on, and a Claude model must be enabled. If someone has already done both for your project, developers skip that stage and go straight to setting up access for their own accounts. A second Google Cloud project would need the same two steps done for it.